Before a meeting, a sales manager named Omar moved a proposals folder on his Mac, gave Claude a task in a cloud session that uses it, and minimized the app. He expected to be asked about the folder's new place, but no question was waiting for him afterward.

Claude Desktop on macOS 14 or later can ask whether to keep a renamed or moved folder connected, but two situations hold the prompt back. It doesn't appear while the Claude Desktop window is minimized, and it doesn't appear while another folder prompt is open.

The chance isn't lost. Claude Desktop tries again the next time that Claude needs the folder, after at least a minute. Omar should restore the window, answer any other folder prompt on screen, wait a minute or more, and have Claude work with the folder again.